**Organization access to data moved in a domain claim**

A Claude Enterprise domain claim closes personal accounts on the company's email domain and can let users move their data into the organization's workspace. Anything that moves, old conversations included, becomes accessible to the organization in the same way as the rest of its data. The organization's Primary Owner can export it, for example. The organization's data retention policies also apply to the moved data.